The audience of a JWT-SVID, the short-lived identity token issued by Idira Secure Workload Access (SWA), should be `https://api.anthropic.com` and nothing else when the token is meant for the Claude API. A token that additionally lists a second service's audience could be presented to Anthropic by that service. Omitting `audience` from the Workload Identity Federation rule does not turn the check off, because such a rule still looks for `https://api.anthropic.com`. In spiffe-helper's `helper.conf`, the request looks like this:

```text
jwt_svids = [{
    jwt_audience       = "https://api.anthropic.com"
    jwt_svid_file_name = "token"
}]
```